A sales lead hands over last year's pitch deck and asks for a revision: one slide duplicated, two dropped, and the text updated.

Since a `.pptx` is a ZIP archive of XML files, the pptx skill in Anthropic's anthropics/skills repository edits it by unpacking, changing and repacking:

```bash
python3 -c "import sys,zipfile; zipfile.ZipFile(sys.argv[1]).extractall('unpacked')" deck.pptx
python scripts/add_slide.py unpacked/ slide2.xml --after slide2.xml
# reorder / delete slides = edit <p:sldIdLst> in ppt/presentation.xml
python scripts/clean.py unpacked/
# edit slide content in ppt/slides/slideN.xml
(cd unpacked && rm -f ../out.pptx && zip -XrDy ../out.pptx .)
python scripts/office/validate.py out.pptx --original deck.pptx
```

The two dropped slides are removed from `<p:sldIdLst>`, and `clean.py` then clears orphaned slides, media and rels. Zipping happens from inside the directory, and the old `out.pptx` is removed first, or deleted parts survive. Passing `--original` baselines the schema checks against the source deck.